**Q: I keep my to-dos in Claude Docs. What keys start a list with checkboxes, and can I tick things off without the mouse?**

Press Cmd+Shift+9 on a Mac, or Ctrl+Shift+9 on Windows, to make a checklist. Once you're on a checklist line, Cmd+Return (Ctrl+Enter on Windows) checks the item, and pressing it on a checked item unchecks it.

The other two list types sit on the neighboring number keys. A numbered list is Cmd+Shift+7 (Ctrl+Shift+7), and a bulleted list is Cmd+Shift+8 (Ctrl+Shift+8). In order, that makes 7 for numbers, 8 for bullets, and 9 for checkboxes.